Measured in the browser's inspector, the "Log in with Claude" button on a local news site is taller than 40 pixels, although nobody edited its styles. The site sets its root font size to 20 pixels for easier reading.

The default measurements of the Claude button, from the Claude Platform OAuth beta (prerelease, and possibly unsuitable for production), come with a condition. They hold at the default 14-pixel font size on a page whose root font size is 16 pixels. There the button is 40 pixels high, with a 20 by 20 pixel logo, 10 pixels between logo and words, an 8-pixel corner radius, and padding of 8 pixels above and below and 12 pixels at the sides. The CSS sets `font-size: 0.875rem`, which is relative to the root size, and every size except the border and the focus outline scales with the button's font size.